Strict tool use is a Claude Platform feature that enforces JSON Schema compliance on Claude's tool inputs. A tool input is the set of arguments that Claude supplies when it calls a tool, and a JSON Schema describes the shape those arguments should have. With strict tool use, conformance to the schema is enforced. The feature concerns what Claude passes into a tool, as opposed to the result that the tool returns.